# Code review: a Python agent loop for Claude's computer use tool

This function uses the Anthropic Python SDK to drive the computer use toolset, `computer_toolset_20260801`, with a supporting model such as `claude-opus-5-6`. It implements the agent loop: Claude requests actions, and the application runs them and reports back. Here `client` is an `anthropic.Anthropic()` instance, `TOOLS` declares only the computer use toolset, and `process_tool_calls` is an application-side helper that runs the requested computer actions in order and collects their `tool_result` blocks.

```python
def sampling_loop(model: str, messages: list[MessageParam], max_iterations: int = 10):
    for _ in range(max_iterations):
        response = client.messages.create(
            model=model,
            max_tokens=4096,
            messages=messages,
            tools=TOOLS,
        )
        messages.append({"role": "assistant", "content": response.content})
        tool_results = process_tool_calls(response)
        if not tool_results:
            return messages
        messages.append({"role": "user", "content": tool_results})
    return messages
```

**History handling: approved.** Each response is appended as an `assistant` message before any action runs, and all results of a turn go back in one `user` message.

**Termination: approved.** There are two exits. An empty `tool_results` means Claude asked for no tools, so the task is complete. Otherwise the `for` loop ends at `max_iterations`, which defaults to 10. Keep that cap, since it guards against an infinite loop running up unexpected API costs.

**Adding tools: needs a change first.** The helper answers only calls to members of the computer use toolset, such as `screenshot` and `left_click`, and the loop reads a turn with no answered calls as finished. That is correct while `TOOLS` holds just the toolset. Once the bash or text editor tool is declared too, a turn containing only a bash call would yield no results and end the loop early. Dispatch those tools' `tool_use` blocks in the same pass as the computer calls.